# Briefing: Tenex's role in the Advantage Solutions Claude deployment

**The partner.** Tenex is an AI transformation firm. Anthropic's customer case study lists it as the partner in the Claude deployment at Advantage Solutions.

**The client.** Advantage Solutions provides retail solutions for consumer packaged goods (CPG) brands and retailers across North America, connecting 4,000 CPG manufacturers to the retailers where their products are sold. It has 60,000 frontline teammates, who run product demos and restock shelves overnight across more than 90% of US zip codes.

**Diagnosis.** Advantage commissioned an enterprise AI diagnostic with Tenex in early 2026. More than 50 active AI use cases came to light, at differing levels of maturity, and the findings pointed to three needs: governance, fluency and clearer priorities. The case study reports that use cases surfacing organically across the business later exceeded 100.

**Platform selection.** Working with Tenex, Advantage picked Claude as one of the platforms to build around. Arman Hezarkhani, Managing Partner at Tenex, said that a company with Advantage's scale and reach "needed a platform with enterprise-grade power and reliability." He called Claude "one of the leading models we could stand up quickly at their scale."

**Curriculum design.** Tenex also helped design the training used in the company's Claude pilot. The 101 level was an orientation on chat, the 201 level covered Claude Cowork for workflows that draw on multiple sources, and the 301 level covered Claude Code.